On a Monday morning, the one engineer behind a museum's exhibit-label writer notices the word "legacy" beside the model that her tool calls, `claude-fable-5-1`, and wonders whether curators will find it broken that week.

They won't find it broken because of that label. Claude Fable 5.1, released on September 1, 2026, has the status "Active (legacy)". It remains available, so requests that name `claude-fable-5-1` can continue. The label signals that a newer model leads the family: Claude Fable 5.2 is the current Fable model, and Anthropic suggests that users of Claude Fable 5.1 consider migrating to it.

She can leave the label writer running for now and read Anthropic's migration guide, which covers what changes when moving from Claude Fable 5.1 to Claude Fable 5.2.